A yacht charter company has three terminal windows open, one per cluster, and is about to wipe the secrets left by the Claude connection it just stopped. An archive of those secrets also sits on a backup drive.

Deleting credentials is the last step in removing a Claude Enterprise MCP tunnel install. Its purpose is to keep a new install from using the certificate authority (CA) again. Work on the departing install only, with its own cluster context, name and directory, so the engineer confirms which window points at that cluster before deleting anything. If the CA was moved to a new first Docker Compose host, check that it's there before deleting `data/`.

The archive follows a separate condition. Delete any backup of these credentials when no install uses the CA.